A shared spreadsheet is how a solar installer's engineering team tracks who added or removed Claude's quote-writing instruction folders. People forget to fill it in, and the rows rarely match what is actually deployed.

Claude Platform can keep this record instead. When an organization's Compliance API is on, its Activity Feed records the creation and deletion of Agent Skills (those folders) and of Skill versions. It covers changes made from the Claude Console, from a CLI sign-in, or with a Developer API key.

Timing matters here. Operations that occur while the Compliance API is off aren't recorded and can't be recovered, so turning it on today won't fill in last month's missing rows. The team should set up the Compliance API first and retire the spreadsheet only after that.